**Zoom REST API error response structure**

Zoom error bodies come in two shapes, according to the REST API common-errors reference in the partner-built Zoom plugin for Claude. A standard error has a numeric `code` and a `message`:

```json
{
  "code": 300,
  "message": "Descriptive error message"
}
```

A validation error uses code 300 with the message "Validation Failed." and adds an `errors` array, each entry holding a `field` and a `message`:

```json
{
  "code": 300,
  "message": "Validation Failed.",
  "errors": [
    {
      "field": "field_name",
      "message": "Error description"
    }
  ]
}
```